Compliance Access Keys (`sk-ant-api01-...`) and Console Admin API keys (`sk-ant-admin01-...`) are the two key types that the Claude Compliance API accepts. If a key of either type fails to authenticate, the API returns 401 Unauthorized, and this holds on every endpoint. The bare 404 `Not found` is not used for that case. A 401 indicates a key that is not recognized, has been deactivated or has expired, so re-enable or replace it before resending the request.